Spending more tokens does not guarantee a proportional improvement from Claude Opus 4.8. At the upper end of the effort parameter, which trades token spend against intelligence, gains appear in some use cases, while the returns might shrink and the model can occasionally overthink. A developer facing a task that demands a great deal of intelligence should therefore run a trial of that top level, `max`, before adopting it.